**Skipping hand-written JSON schemas for server tools in Python**

A Python developer who needs a server tool, for instance one that edits a document, can avoid authoring its JSON schema by hand. A decorator defines the tool, while type hints and Field descriptions go into its implementation. These are the means that the Model Context Protocol (MCP) Python SDK offers for defining the tools of an MCP server that connects Claude to outside services.